**Q: I'm on Windows with a PowerShell script that pulls our gateway key. What do I put in Claude Code's settings? I pasted the path as is, single backslashes and all.**

Set the `apiKeyHelper` key, which names the command Claude Code runs to fetch your LLM gateway credential, in `%USERPROFILE%\.claude\settings.json`. Give it the full PowerShell invocation, and escape each backslash by doubling it, since the value is a JSON string:

```json
{
  "apiKeyHelper": "powershell -NoProfile -File C:\\scripts\\get-gateway-key.ps1"
}
```

The script could read from a vault, for example:

```powershell
vault kv get -field=api_key secret/llm-gateway/claude-code
```

It should print the credential alone. Starting with Claude Code v2.1.227, a banner or log line in the output breaks the helper.